An `evaluated_permission` value of `ask` stays on a custom tool call even after the client has allowed it in a Claude Managed Agents session with async tools (beta). On reconnect, the value alone therefore doesn't show that a confirmation is still due. When the client answers the calls that are left, it runs an already allowed custom tool call and returns a custom tool result, with no second confirmation.